An operations analyst named Femi runs a browser agent with a supplier portal open in one tab and a spreadsheet in another. Some tool calls say nothing about which tab they concern, and he needs to know where those actions belong.

They belong to the active tab. In the Claude beta Messages API, the inputs of the browser toolset's `type`, `wait` and `zoom` tools (`BetaBrowserTypeInput`, `BetaBrowserWaitInput` and `BetaBrowserZoomInput`) each accept `tab_id`, an optional string or null that names the tab to act on. When it is omitted, it defaults to the active tab.

These two `type` inputs show the difference, with a placeholder for the tab's identifier:

```json
{ "text": "PO-1042" }
```

```json
{ "text": "PO-1042", "tab_id": "<tab id>" }
```

The first types in the active tab, and the second types in the tab that it names.